**Q: What can the Claude for Legal connectors actually do with my data, and how do I set them up?**

In Anthropic's Claude for Legal, an MCP connector lets Claude read from your data and, where scoped, write to it; the skills and commands use these connectors. Two are used by all plugins. Slack lets Claude read channels, search, and send messages and canvases in your workspace. Google Drive lets it read docs, sheets and slides and fetch by link from your account. Connectors marked "customer subscription" need your own account and API key. You configure those in each plugin's `.mcp.json` file or with `claude mcp` in your Claude Code setup.